**Comparison: Private Equity and Investment Banking Use of Crunched with Claude Opus 4.5**

Anthropic's case study on Crunched, an AI analyst for Excel power users in finance and consulting, describes two groups of dealmakers whose work changed when Crunched ran on Claude Opus 4.5. One group gained depth sooner in a deal, and the other gained additional scenarios for its client work.

| | Private equity teams | Investment bankers |
|---|---|---|
| What changed, per the case study | Full analytical rigor was brought to early-stage deals | Additional scenarios were run |
| Stated earlier condition or effect | Those deals previously received deep analysis only at later stages | The scenarios strengthened client recommendations |

For private equity, the reported difference concerns when thorough analysis happens. A deal no longer had to advance to a later stage before getting the deep treatment. For investment banking, the reported difference concerns how much analysis supports the advice, because bankers examined more scenarios and their recommendations to clients were stronger for it.

Serving both groups involves tailoring the product to particular workflows, meaning the specific modeling tasks a firm performs. Crunched uses a forward-deployed model, in which it adapts to each firm's modeling and data integration needs. Michael Sakowski, co-founder of Crunched, credited Anthropic with helping on this point: "Anthropic allowed us to be more specific in the workflows we tailor to, delivering higher time savings." His statement links greater workflow specificity with larger time savings, and it is the view of Crunched's co-founder as quoted in the case study.